# Design note: body size, concurrency, and disk for an Agent Proxy request hook

Claude Code's self-hosted Agent Proxy can run a request hook, an executable named `request` that reads a request on standard input and passes, blocks, or answers it. Two settings shape the resources that a hook needs: `SELF_HOSTED_AGENT_PROXY_HOOK_MAX_BODY_BYTES`, the hook's body limit, and `SELF_HOSTED_AGENT_PROXY_HOOK_MAX_PROCESSES`, the number of hook runs allowed at once.

**Body limit.** A body longer than the limit is cut short for the hook only, and the hook's environment then has `CLAUDE_AGENT_PROXY_BODY_TRUNCATED` set to `1`. The destination still receives the whole body, including the part that the hook never saw. A rule that reads the body should therefore block a request whose body was truncated.

**Concurrency.** Once `SELF_HOSTED_AGENT_PROXY_HOOK_MAX_PROCESSES` runs are in progress, further requests wait. If no run ends within the timeout, the proxy answers 503. The hook should be fast for this reason.

**Temporary storage.** With a hook in place, request bodies and the hook's output pass through files in the proxy's temporary folder. That folder is `TMPDIR`, which is `/tmp` by default. It belongs on a disk that you trust. It also needs room for `SELF_HOSTED_AGENT_PROXY_HOOK_MAX_PROCESSES` bodies, each at the hook's body limit, plus the hook's output.

The two settings multiply in that disk estimate. Raising either the body limit or the process count raises the space that `TMPDIR` must have, so recompute the estimate whenever one of them changes.